Step 4 of the skill in Anthropic's single-agent-loop-kit keeps a subagent in its own context but has the main agent call it as a tool and receive a structured result. When that change scores worse on the eval, the step names three usual causes. The tool description may not say when to call the tool. A required fact may have been left out of the call. Or the main agent may repeat the subagent's result without its caveats.